A question about the current time may lead Claude to request a datetime tool, while a question like "What is 1+1?" gets an immediate answer with no tool involved. An application that sends both kinds of question to Claude on Amazon Bedrock therefore receives two different kinds of response and has to cope gracefully with each one. Handling tool requests and direct answers side by side, turn after turn, is the core requirement of multi-turn conversations with tools on Bedrock.